"Where do we sign up to run the agent server ourselves?" asks an infrastructure engineer at a vineyard-management software company. The team already operates its own cluster and a few container hosts, and it wants its harvest-planning agent served from that same infrastructure.

Self-hosted Claude Managed Agents fits this setup, since it is deployed either on Kubernetes or on Docker Compose. Access comes by request: the engineer contacts the company's Anthropic account team and asks for it.

One check is worth making first. A colleague may already have arranged access for one of the company's Claude Console organizations. A member of such an organization signs in to the Claude Console at https://platform.claude.com and switches to that organization to reach the self-hosting material.